# The Edit tool: what goes in and what comes back

In the Claude Agent SDK for Python, `Edit` is the tool that replaces text inside a file. Its input has three required strings and one flag. `file_path` is the absolute path of the file to modify, `old_string` is the text to replace, and `new_string` is the text that takes its place. The optional `replace_all` extends the change to all occurrences and is False by default.

```python
{
    "file_path": "/home/dev/app/config.py",
    "old_string": "DEBUG = True",
    "new_string": "DEBUG = False",
}
```

Input keys are snake_case, while the output switches to camelCase. The result repeats the request as `filePath`, `oldString` and `newString`, and `replaceAll` says whether all occurrences were replaced. `originalFile` holds the contents from before the edit and may be None. `userModified` records whether the user changed the proposed edit before accepting it.

The change itself is described in two ways. The first is `structuredPatch`, a list of diff hunks. A hunk has four integers (`oldStart`, `oldLines`, `newStart`, `newLines`) and `lines`, a list of strings.

The second is `gitDiff`, an optional git diff summary for the file, which code should not assume is there. When it has a value, it contains these keys:

| Key | Type or values |
| :- | :- |
| `filename` | `str` |
| `status` | `"modified"` or `"added"` |
| `additions`, `deletions`, `changes` | `int` |
| `patch` | `str` |
| `repository` | GitHub owner/repo when available, otherwise None |